**The working folder as the source of format**

The working folder in Claude Cowork, meaning the local folder Claude has access to, can supply the format for controls documentation. When the risk and control matrix (RCM) template and the prior-year narrative are in it, the phrase "our standard format" in a prompt resolves to the team's actual columns and headings, with nothing pasted in. Dropping an example you like into the folder goes further: Claude matches its structure and voice.